# On-call notes: reading Linked billing symptoms

These notes cover an OAuth app that uses Linked billing (beta, Claude API), where customers pay for Claude usage through their own Claude organization. The operator service account is the account in your organization that bills them.

**Symptom: `invalid_scope` on a pushed authorization request.** Ask whether anyone edited the app's scopes in the last few minutes. If so, the change may not have reached `auth.claude.com`, so wait and send the request again. Otherwise, compare the requested scopes with the **Permissions** tab, because the request may ask for one that the app lacks.

**Symptom: `unauthorized_client` on every refresh of a working token.** This is the response after the operator has been changed or archived. Tokens that were already revoked or expired get `invalid_grant` after a change, and can get either error after an archive.

**Symptom: all code exchanges refused, and the Console shows Delete app.** The operator was archived. Leave the button alone, since the refusals last only until the app has a new operator. Check the app's default workspace first: if that is archived too, the Console can't select a new service account, and you need Anthropic support. Otherwise, agree on a time with customers and proceed in this order:

1. Unlink each linked customer in the Console. The unlink endpoint needs the archived account, so it won't work.
2. Create another service account and its federation rule, with membership in the default workspace.
3. On **Client authentication**, click **Change** under **Operator service account**, select the account, and click **Change service account**.
4. Authenticate the back end as the new account and wait a few minutes.
5. Have each customer link again.